**Q: With the Claude API PHP SDK, I assumed my HTTP timeout would end a `createStream()` call that stops sending data halfway. It just sits there. What's missing?**

On `createStream()`, the streaming method, the timeout covers only the wait for the response to start. A stall after that point isn't limited by it. For that case, add Guzzle's `'read_timeout'` option alongside `'timeout'`. This client, for example, can be given per request in `requestOptions:` (the 10.0 is an example value):

```php
use GuzzleHttp\Client as GuzzleClient;

$requestOptions = [
    'streamingTransporter' => new GuzzleClient([
        'timeout' => 5.0,
        'stream' => true,
        'read_timeout' => 10.0,
    ]),
];
```

Plan your error handling accordingly: a mid-stream read timeout is raised by the HTTP client, not by the SDK.